After outbound traffic was locked down, a podcast-transcript cleanup agent could no longer download the npm modules it uses to reformat captions. Its developer had chosen the `limited` network policy for the agent's Claude Managed Agents environment, the reusable template that containers are created from. That policy denies by default, and the switch for package registries, `allow_package_managers`, defaults to `false`. Setting it to `true` permits PyPI, npm and similar registries:

```json
{
  "networking": {
    "type": "limited",
    "allow_package_managers": true
  }
}
```

The field is optional, so leaving it out simply keeps the registries closed. It adds no hosts for the `web_search` and `web_fetch` tools, which depend on `allowed_hosts` under `limited` networking. When the fix is applied as an update to the existing environment, it reaches new containers only; sessions that already exist keep their original configuration.